Some large results cannot be split sensibly into pages, yet many agent harnesses truncate tool output beyond a threshold. An Agent Skill script in that position can make the agent choose a destination. Naming a file, as in `--output report.csv`, sends the results there, while `-` is an explicit opt-in to standard output (stdout). The script enforces the choice by requiring agents to pass the `--output` flag.